**Delaying sign-in until a tool needs the user's account**

Imagine a remote MCP server where some tools work without knowing who the user is and others depend on the user's account. A developer can let people in Claude use the first group immediately and hold the sign-in request until Claude arrives at a tool from the second group. For Claude connectors, this behavior is called lazy authentication.